**Does the demand-intake skill save its file straight away, or do I get to look first?**

You get to look first. The `demand-intake` skill, part of the litigation-legal plugin in Anthropic's claude-for-legal GitHub repository, gathers context for a demand letter and writes it to a structured `intake.md` file. Before that write happens, the skill instructs Claude to show you the draft intake and flag anything thin. The prompt it supplies is:

> Here's the intake. I notice [thin spots]. Before I save, anything to add?

The bracketed `[thin spots]` is a placeholder for whatever looks underdeveloped in your answers. That question is your chance to fill gaps before the record is stored, and the separate `demand-draft` skill later reads from the saved file.